**Glossary for multi-language teams: forcing tool calls in the Claude API**

**Forced tool use.** A request setting that obliges Claude to call a tool even where a direct answer was possible. It is not universal: Claude Fable 5.2 and 5.1, Claude Mythos 5.2 and 5.1, Claude Opus 5.6 and 5.5, and Claude Sonnet 5.6 and 5.5 respond to it with a 400 error whatever the thinking settings. Other models, such as Claude Opus 5, accept it.

**`tool_choice`.** The parameter that controls forcing. Its spelling depends on the SDK language:

| SDK | Name |
| --- | --- |
| Python | `tool_choice` |
| Java, PHP | `toolChoice` |
| C#, Go | `ToolChoice` |

**Type `tool`.** Forces one tool that the developer names, as in `{"type": "tool", "name": "send_email"}`.

**Type `any`.** Written `{"type": "any"}`, it forces a call and leaves the selection of the tool to Claude.

**Adaptive thinking.** The thinking mode that is compatible with forced tool use on models that accept forcing.

**Manual extended thinking.** The mode set with `thinking: {type: "enabled"}`. Sending it together with type `tool` or `any` returns an error, even on a model such as Claude Opus 5 that otherwise accepts forced calls.

**Strict tool use.** Enabled by putting `strict: true` on tool definitions, it concerns whether a call's inputs match the schema. Pairing it with type `any`, on a model that accepts forced tool use, guarantees two things together: Claude calls a tool, and the inputs conform to your schema.